A developer who wants one small edit and nothing more should say so, since Claude Opus 5 can add unrequested steps or reinterpret the job. An effective prompt has the model deliver the request at its intended size, settle routine judgment calls alone, and check in only if different readings would produce materially different work. A request that looks mistaken, or a better approach, gets one sentence of comment while the work proceeds as asked. The model finishes everything requested and avoids actions clearly beyond it. This explicit scope constraint is meant for narrow tasks.